An infrastructure engineer writes middleware for the Anthropic Ruby SDK's client that sometimes fails for a moment, and he wants those failures tried again like a dropped connection would be. The SDK already counts transport failures as retryable. `APIConnectionError`, with `APITimeoutError` beneath it, is a transport failure with no status. It shares the `APIError` parent (`url`/`status`/`headers`/`body`) with `APIStatusError`, the error used when the service did answer with an error.

For his own failures there is `RetryableError`. Middleware opts a failure into the retry loop by raising it, or by wrapping it anywhere in the exception's `cause` chain. It does not have to be the outermost exception. All of these classes derive from `Anthropic::Errors::Error`.